A solo advisor has a client meeting tomorrow and hasn't linked any system that holds private fund data. He expects to be stuck.

The `/alts-brief` skill in Anthropic's Claude for Financial Advisors plugin covers this with its Connector Placeholder Convention. If the reads of iCapital, Addepar and CAIS all return `NOT CONNECTED`, Claude says: "This is where I'd make a call out to [platform] to pull [client]'s alts positions once that connector is available." It offers a fallback (upload a PDF/CSV statement or export, or paste position details) and writes the brief without waiting. The position table carries one row of "— pending [source]" cells, never an invented fund or figure. Each flag names what it is missing, and questions go in the close after the file exists. Anything he provides afterwards prompts a fresh pass over the same brief.